**Troubleshooting daily briefings and wraps in Claude Cowork**

This entry covers the "Daily bookends" workflow, in which Claude Cowork writes a morning briefing and an evening wrap.

**A tool is missing from the briefing.** Check whether that tool has a connector. Claude works directly with your systems through connectors, and each tool that you want it to use needs one of its own. Permissions and access are under your control, so review those as well.

**Yesterday's unfinished items don't show up, or you keep re-explaining context.** The workflow relies on each run reading yesterday's file and on the wrap feeding the next briefing. Confirm that Claude is pointed at your `Daily` folder, where briefings and wraps are saved as `YYYY-MM-DD.md`. That folder is how the evening run sees the morning's plan and how a Monday briefing looks back over the previous week.

**The briefing is too long to read.** Put a length limit in the prompt, such as "Keep it under a page."

**The layout is hard to scan.** Name the sections in the prompt: what's on fire, what's due, who's waiting on you, and the top three things to do first. A fixed shape like this takes about thirty seconds to scan.

**The structure or voice isn't yours.** Drop an example that you like into the working folder for Claude to match.

**You can't tell which parts to verify.** Add "flag anything you're not confident about" to the prompt, and start your review with the flagged items.